**Telling a bad key from a broken app**

A 403 from either vendor during a local curl test is "a key problem, not a quickstart problem." Separating those cases early means sending two requests from your own machine, with `.env` loaded, before any sandbox takes part. One goes by GET to `https://developer.nps.gov/api/v1/alerts`, carrying `NATIONAL_PARK_SERVICE_API_KEY` in the `X-Api-Key` header. The other goes by POST to `https://api.windy.com/api/point-forecast/v2`, carrying `WINDY_API_KEY` as the `key` field of the JSON body. Working keys yield JSON from both. This check closes the first step of the setup walkthrough for the road trip planner in Anthropic's `claude-quickstarts` repository.

```bash
curl -sS "https://developer.nps.gov/api/v1/alerts?parkCode=acad&limit=1" -H "X-Api-Key: $NATIONAL_PARK_SERVICE_API_KEY" | head -c 300
```